**Q: I've always treated rising usage as the best sign that a customer will renew. Does the churn playbook in the Agent SDK workshop's account-intelligence breakout agree?**

It takes the opposite position. In this breakout of Anthropic's Agent SDK workshop (anthropics/agent-sdk-workshop), the sales playbook `kb-churn-signals` lists executive sponsor departure as the #1 leading indicator of churn, regardless of usage metrics. Its wording is: "Usage is a lagging indicator. Sponsor departure is a leading one." A leading indicator predicts churn before usage declines, so strong current usage does not protect the account. The prescribed response is: "Action: Immediately identify and cultivate a new champion before the renewal conversation. Do NOT wait for usage to decline."